**Q: Once an MCP extension hits Stable, it's switched on automatically, right?**

It is not. Under SEP-3392 (Extension Lifecycle, created 2026-09-25), a Model Context Protocol extension remains disabled by default at every stage of its lifecycle: Experimental, Beta and Stable alike. An implementer who wants one has to opt in deliberately. Reaching Stable changes the stability promise, meaning the extension then changes only with a new core protocol revision, but it does not change the default. The SEP counts the disabled default among its security controls, because Experimental and Beta extensions iterate without Core Maintainer review and an insecure design could be implemented before a security expert reads it.